The Salesforce Headless 360 MCP Server is a Beta Service, according to its listing in the Claude marketplace on claude.com. The listing, which carries the label "Salesforce - Beta", directs readers who want to learn more to the developer documentation. That documentation is located at https://developer.salesforce.com/docs/platform/hosted-mcp-servers/guide/headless-360-mcp.html.